**Q: Our team is drowning in pull requests, and someone mentioned that Factory has an AI reviewer. What does it actually do?**

They probably meant the Review Droid, one of Factory's key products. Factory calls its AI-powered systems Droids, and the Review Droid, which is powered by Claude, automates the code review process. Anthropic's case study on Factory lists four things it does once deployed. It analyzes pull requests, provides contextualization, leaves inline comments, and helps other reviewers understand the changes. The case study says that the Review Droid, along with Factory's Code Droid, dramatically reduces the time engineers spend on routine tasks so they can focus on higher-level problem-solving and new opportunities.